A technical writer at a software consultancy is preparing a one-page cheat sheet for client teams who embed Zoom's automated assistant in their websites. He needs the full set of functions a page can call, spelled exactly.

According to the virtual-agent skill in the Zoom plugin, a partner-built Claude plugin in the anthropics/knowledge-work-plugins repository, Zoom Virtual Agent on the web has eight listed methods:

```text
close()
endChat()
hide()
show()
ChangeCampaign(id, channel?)
updateUserContext()
waitForInit()
waitForReady()
```

Several of them appear in the skill's web lifecycle. `waitForReady()` is one way to wait after the script is injected, `close`, `show`, `hide` and `endChat` are among the control calls, and `updateUserContext()` optionally refreshes user variables. Only `ChangeCampaign` is shown with arguments, an `id` and an optional `channel`. His sheet should keep each name's capitalization as listed.